An event planner would like her Claude Code assistant to put a thumbs-up reaction on a text, fix a typo in something already sent, and answer inside a reply thread. The iMessage plugin for Claude Code does none of these three things.

The limit comes from how the plugin sends. It uses AppleScript to drive Messages.app, and AppleScript can send messages but cannot tapback (react to a message), edit or thread. Those actions require Apple's private API. What the assistant can send is new messages, with text and optional files, through the `reply` tool.

For people who need tapbacks, edits or threading, the plugin's README points to BlueBubbles (https://bluebubbles.app). That route carries a condition the planner has to weigh: BlueBubbles requires disabling SIP on the Mac.